# Worked example: reading a `PluginVersion` response

An administrator at a Claude Enterprise organization calls the Claude API's Get Plugin Version endpoint, `GET /v1/organizations/plugins/{plugin_id}/versions/{version}`. Its Plugins API is unavailable to Claude Platform (Claude Console) organizations and to organizations with HIPAA readiness enabled. The example 200 body looks like this:

```json
{
  "id": "pluginver_01KaZmQpRsTuVwXyZ2b4c6d8",
  "components": [
    {
      "description": "description",
      "name": "review-pr",
      "type": "skill"
    }
  ],
  "content_scan": {
    "assessment": "warn",
    "reason": "credential_exposure",
    "status": "completed"
  },
  "created_at": "2026-03-14T09:26:53.589793Z",
  "created_by": {
    "email_address": "user@example.com",
    "type": "user_actor",
    "user_id": "user_01WxYzAbCdEfGhJkMnPqRsTu"
  },
  "description": "Reviews pull requests against your team's conventions.",
  "display_name": "Code Review Helper",
  "manifest_version": "1.2.0",
  "plugin_id": "plugin_01JyHfbRkZvD1gW7oTqXc3Ne",
  "reach": "contained",
  "release_notes": "Adds a review checklist for database migrations.",
  "type": "plugin_version"
}
```

**Which version is it?** The object's `type` is `"plugin_version"`. Its `id` starts with `pluginver_`, while `plugin_id` points to the Plugin. The `display_name` is "Code Review Helper", `manifest_version` is `"1.2.0"`, and `reach` is `"contained"`. The `description` and `release_notes` fields carry short text about the Plugin and this release.

**What does it contain?** The `components` array lists entries with a `name`, a `description` and a `type`. Here the array holds one entry, a `"skill"` called `review-pr`.

**Who created it, and when?** The timestamp sits in `created_at`. The `created_by` object supplies a `type` (`"user_actor"` here), a `user_id` and an `email_address`.

**What did the scan report?** The `content_scan` object has three fields. In this response `status` is `"completed"`, `assessment` is `"warn"` and `reason` is `"credential_exposure"`.